A pre-launch checklist for a Claude Managed Agents (beta) webhook handler that drives self-hosted workers has four entries. Can the handler identify its environment? That takes the environment ID. Can it authenticate? That takes the environment key. Does it have somewhere to work? Create the working directory ahead of time, `/workspace` in the examples, and give the handler's user write access. Can it verify incoming payloads? For that, export the webhook signing key as `ANTHROPIC_WEBHOOK_SIGNING_KEY`:

```bash
export ANTHROPIC_WEBHOOK_SIGNING_KEY="whsec_..."
```